**Scripting changes to plugin marketplaces**

Kwame administers the lab machines at a coding bootcamp. Each term he scripts changes to the marketplaces that Claude Code installs plugins from, and he wants a reliable record of which changes worked.

`claude plugin marketplace add`, `claude plugin marketplace remove` and `claude plugin marketplace update` all accept `--json`. Each prints one JSON object on the last line of stdout containing `command`, `outcome` and `message`. The `command` value is `marketplace-add`, `marketplace-remove` or `marketplace-update`. Two more fields appear only when they apply: `marketplace` names the marketplace acted on, and `failureCode` gives a code for the failure, such as `invalid_source`.

One argument needs special handling. With the reserved name `anthropic-plugin-directory`, `add` and `remove` can print no result line, so Kwame's script should check the exit code for that name.